**Q: I'm new to this. What should I have ready before running `/seo-audit` from Anthropic's Marketing plugin?**

The `/seo-audit` skill in the Marketing plugin (anthropics/knowledge-work-plugins) tells Claude to gather four inputs from you and to ask before proceeding if they are not provided:

1. A URL or domain for the site to audit, or a topic/keyword if you are running in keyword research mode.
2. The audit type, such as a full site audit or a technical SEO check. An unspecified type defaults to a full site audit.
3. Target keywords or topics, meaning terms you already target or want to rank for. These are optional.
4. Competitors, meaning domains or companies to compare against. These are optional too.